A film studio's wrap-up tool removes a production's Claude project and files through the Compliance API. Its Python handler searches 403 messages for a phrase copied from a project delete, and it misses the refusals on files.

A delete 403 is not always about a key's scopes. An organization's compliance settings can refuse `DELETE /v1/compliance/apps/projects/{project_id}` on a project in the new projects experience, or `DELETE /v1/compliance/apps/chats/files/{claude_file_id}` on one of its files. The two calls word the message differently, so the handler should read `error.details.error_code` from the parsed JSON body:

```python
def refused_by_settings(body):
    details = body["error"].get("details") or {}
    return details.get("error_code") in (
        "organization_requires_own_api_key",
        "organization_compliance_restricted",
    )
```

A third refusal has no error code. Its message begins `Your API key can delete this kind of`, and the handler has to recognize it by that text.